The night before a lab on ecosystems, a science teacher asks Claude for three leveled handouts and a plan for himself. He needs files he can edit and print. His worry is that something breaks and he receives a long chat reply that he mistakes for the finished set.

Anthropic's k12-lesson-differentiation skill, part of the anthropics/k12-teacher-skills repository, addresses this case directly. If making the documents fails entirely, Claude is told to say so, and not to silently fall back to chat. The skill's deliverable is one teacher-facing plan and three student-ready tier documents in editable, printable form. The skill also governs the wording of the bad news: Claude says that the documents couldn't be made, in teacher language, rather than reporting that a script or JSON failed.